**84-98% of input tokens at the worker rate**

Between 84% and 98% of a two-model team's input tokens were billed at the cheap worker rate, while the team read roughly as much as a solo frontier agent did. The comparison matched the rigor of the two arms: the solo agent faced an identical question, with the same tools and verification standard. These figures come from the authors' own runs of the Claude Cookbook orchestrator-pattern notebook (July 2, 2026) for the Claude Managed Agents beta, and they predate the notebook's switch to the `multiagent_20261001` type.